**Where your authorization server's issuer URL appears in a grant**

Publish `https://auth.example.com` as your authorization server's issuer, and the JWTs that Anthropic sends you for Claude Managed Agents agents carry `["https://auth.example.com"]`: that URL, unchanged, as the sole array item. It is distinct from the customer issuer, an Anthropic URL identifying the organization that runs the agents, which goes in `iss`. The claim holding your URL is `aud`, the audience of the workload authorization grant. Access to this beta feature is by request.